# How to start your first Claude Code Remote Control server

Server mode is a Claude Code CLI process that waits for claude.ai/code or the Claude mobile app to connect to sessions on your machine. You need a claude.ai login on a Pro, Max, Ultra, Team, or Enterprise plan. API keys are not supported, and on Team and Enterprise an Owner must turn Remote Control on first.

1. **Run the command in your project directory.** Either `claude remote-control` or its alias `claude rc` works.

   ```bash
   claude remote-control --name "My Project"
   ```

   The `--name` value is the title shown in the session list at claude.ai/code. With no explicit name, Claude Code generates one that begins with your machine's hostname, such as `myhost-graceful-unicorn`. To replace the hostname, pass `--remote-control-session-name-prefix <prefix>` or set `CLAUDE_REMOTE_CONTROL_SESSION_NAME_PREFIX`.

2. **Accept the one-time confirmation.** The command explains what Remote Control does and asks `Enable Remote Control? (y/n)`. Answer `y` to start the server. Declining makes Claude Code exit without starting it, and the question returns on your next run.

3. **Connect from the other device.** Open the URL displayed in the terminal, or press spacebar to get a QR code for your phone.

4. **Start typing.** The server has already created one session in the current directory, because `--create-session-in-dir` is on by default. The `--no-create-session-in-dir` flag starts with none, but Claude Code then archives the server's sessions when you stop it, which leaves nothing to resume.

5. **Leave the process running.** While a remote session is active, the terminal displays connection status and tool activity.